A support-desk team imports old chats from another helpdesk as examples for Claude. Supervisor notes in those chats were converted into one-turn instructions, and the replies show no sign of them.

The conversion used turn-scoped system messages (`clear_at: "next_user_message"` on a `role: "system"` message, a Claude API beta with the `mid-conversation-system-clear-at-2026-08-21` header). Such a message reaches the model only while no user message follows it. In history you write yourself, like few-shot examples or imported transcripts, one followed by an assistant turn and a user message therefore never renders.

Decide per note. If the model should read it, leave `clear_at` unset and it renders on every request. If not, omit the message.

This choice covers self-written history only. When resending a conversation with the thinking blocks Claude returned, keep every message exactly as it was, including `clear_at`.